Every call from a telecom company's security automation playbook to the claude.ai chat list fails with 403 Forbidden. The playbook authenticates with a key that begins `sk-ant-admin01-`.

That prefix marks an Admin API key, and the Compliance API's chat, file, project and attachment endpoints are not available to Admin API keys. These endpoints, which only Claude Enterprise organizations can use, need a Compliance Access Key. It is created in claude.ai, begins `sk-ant-api01-`, and is sent in the `x-api-key` header.

Two scopes matter, and both are granted only on Compliance Access Keys:

- `read:compliance_user_data` covers retrieval.
- `delete:compliance_user_data` is required in addition, and only for the delete endpoints.

A playbook that just reads chats needs the first scope alone. One that also removes chats, files or projects needs both scopes on its key.